**The diagonal of a confusion matrix**

The diagonal of a confusion matrix, a grid that sets true categories against predicted ones, holds the correct predictions. The Claude Cookbook guide "Classification with Claude" (May 19, 2024) uses it to read the results of its insurance ticket classifiers. For a random classifier, predictions are scattered across all categories with no meaningful pattern. A structured classification approach should show a much stronger diagonal, which indicates that it is distinguishing the categories instead of guessing.